Aisha switches all day between back-end tickets and front-end fixes at a travel startup. She doubts she will remember to tell her coding agent to check current web practices each time a page-related task comes up.

With the Modern Web Guidance plugin from the Claude marketplace, she does not have to remember. Its skill activates automatically when the agent works on any of five kinds of task: web UI, layout, scroll/motion features, performance optimization, or Web APIs. If Aisha asks the agent to rework the layout of a results page or speed up a slow screen, the skill comes into play without a separate instruction. It can also be invoked directly. When she wants guidance on a specific feature or use case, she can trigger the search herself:

```
/modern-web-guidance
```